**Inputs that make Claude's image answers less reliable**

An icon smaller than 200 pixels, a sideways photo, or a poor-quality scan can each lead a Claude model, Claude Sonnet 5.6 included, to misread the content or hallucinate details. A picture crowded with many tiny items raises a different problem: the count that comes back is an approximation and may be off. Developers sending images through the Claude API will find these two behaviors among the limitations of Claude vision, under the names accuracy and counting.